# Decision Guide: Does a Claude Code Action Pull Request Need the `breaking-change` Label?

Contributors to anthropics/claude-code-action, the repository for the Claude Code action that works on GitHub pull requests and issues, have one question to answer about compatibility. The contributing guide frames it this way: could a workflow that works today fail or behave differently after upgrading, with no change on the workflow's side?

**If the answer is yes,** add the `breaking-change` label. The test turns on "could", so a possible failure or a possible change in behavior is enough to call for it.

**If the answer is no,** the guide's condition for the label is not met.

**Why the label matters.** Workflows on `@v1` get each release straight away. The guide calls the label their only warning.

**What the label does.** It has two visible effects. Labeled pull requests go in their own section of the release notes, and the title of the release says `(breaking changes)`.

**What to write.** The release notes show nothing from the pull request except its title. Word the title so that it says what changes.

**How to see your change running.** When modifying the action, the guide has you test in a real GitHub Actions workflow. Create a test repository and name your own branch as the action source:

```yaml
uses: your-username/claude-code-action@your-branch
```

That line points the test repository's workflow at your branch, so the run uses the modified action.